**`tool_addition` and `tool_removal`: current beta headers**

`tool_addition` and `tool_removal` are the content blocks that add and remove tools between turns of a Claude API conversation. Enable them with `inline-tools-2026-09-15` (by value or by reference) or `mid-conversation-tool-changes-2026-07-01` (by reference). A removal in Python looks like this:

```python
{"role": "system", "content": [
    {"type": "tool_removal", "tool": {"type": "tool_reference", "name": "get_weather"}},
]}
```

A removal must sit immediately before an assistant message, or last in `messages`. Earlier previews of the feature used another beta header and other block shapes, and both of those are deprecated.